Halfway through configuring her family law clinic's assistant, Professor Lindqvist realizes the school has not yet told her which Claude account the clinic uses. She cannot answer today and wonders what this means for her students.

She is running the `cold-start-interview` skill of the `legal-clinic` plugin, from Anthropic's claude-for-legal repository. That skill lists four ethical and confidentiality preconditions: account tier and data-handling terms, client consent and disclosure of AI use, handling of privileged and confidential material, and heightened-confidentiality concerns by practice area. Her open question falls under the first.

When any precondition is unresolved, the skill tells Claude to do two things. Claude flags the open item in the plugin config, the CLAUDE.md file that the plugin's skills read. Claude also notes that students should not use the plugin on real client matters until the item is resolved.